A marketing director at a regional hospital foundation, Tomás, gets useful analysis from Claude but finds that it rarely turns into assigned work for the design and events teams. He also doesn't want those teams to abandon the routines they already follow in Asana. The Asana connector in the Claude marketplace is described with both concerns in view. According to its listing, the connector lets users coordinate work across teams "while connecting AI insights to real deliverables." The listing also says it complements an Asana workspace with 30+ tools for work management alongside a team's existing workflows. Those are the listing's own claims. Tomás can add the connector from its marketplace page with the "Add to Claude" button.